**Design note: credentials for the Claude apps gateway admin API**

The admin API of a Claude apps gateway controls spend limits, the daily, weekly, or monthly ceilings placed on a developer, a group, or the whole organization that shares one credential. The gateway enforces these caps live on inference requests, so it matters who can change them and how each change is recorded. The API accepts two kinds of credential.

**Keys.** A caller sends an `x-api-key` header that matches a configured key. Keys in `admin.write_keys` have full access, and keys in `admin.read_keys` are limited to `GET` requests. Every key carries an `id`, and the audit log shows its actions as `admin-key:<id>`.

**Bearer tokens.** A caller presents a gateway bearer token whose `groups` claim includes one of the groups in `admin.admin_groups`. This grants full access. The audit log records the action as `oidc:<sub>`, where `sub` is the stable OpenID Connect user ID from the identity provider.

**Decisions.**

- Terraform, CI, and each other automation receive separate keys. A key shared among them would put one `id` on all their audit entries.
- A job that only reads limits uses a key from `admin.read_keys`, since it needs nothing beyond `GET`.
- Human administrators use the bearer token. Their entries then name the person, while a key's entry names only the key.
- Membership in `admin.admin_groups` is treated as full access, because that is what the token grants.